**Code Review is off. Still seeing billed Claude reviews on pull requests. Why?**

Look for a Claude Approvals policy. Turning off a repository's **Code review** switch, or the switch under **Review** in **Organization settings > Claude Ship** on claude.ai, doesn't prevent an Approvals policy from starting reviews, and those reviews are billed. There are two ways to stop them: change the policy, or turn off Approvals. Until you do, they aren't uncapped if you've set a limit, because the spend limit for Claude Code Review applies to reviews started by an Approvals policy too.